# Do and don't: an operator console for sessions with async tools

An operator console shows Claude Managed Agents sessions (beta, header `managed-agents-2026-04-01`) that it didn't create, lets staff answer tool calls, and displays usage. With async tools, the agent makes its calls from short scripts that it writes and carries on while they run, which affects all three jobs.

**Opening a session**

- Do check `async_tools` on the session response and use it to select how the console answers calls. The field is `asyncTools` in Java and PHP, and `AsyncTools` in C# and Go.
- Don't show an error page when that field holds a `type` (C#, Go: `Type`) or another field that the console has never seen. The code has to tolerate both.

**Showing a `bash` call that needs confirmation**

- Do tell the operator that the shell's state can change while the call waits. What was true of the shell when the call appeared may not be true at the moment of approval.
- Don't describe the pending confirmation as a pause of the agent. A call that waits on the operator leaves the agent's other work running.
- Do keep reading the event stream during the review, and send the decision as a `user.tool_confirmation` event.

**Displaying usage**

- Do expect model requests that no new user message explains. Each time a script gives output, the agent can read it in a new model request, so a script that gives output many times can lead to many requests.
- Don't estimate the number of model requests from the number of messages that users sent.